An IT administrator, Ingrid, gets a ticket from a developer on a Claude Desktop version before 4.23118.0, running on third-party (3P). The developer saw "Importing a claude.ai export needs a newer version of this app", closed the wizard, sent a message in a new conversation to trigger the download, waited for the reply, and still sees the message. Ingrid's first idea is to delete the old helper program so a fresh one has to install.

That helper is the Claude CLI binary, which runs both claude.ai imports and conversations, and the earlier version should stay in place. The developer's conversations run on it until the download of the current version succeeds. What Ingrid should do is follow the troubleshooting titled "Workspace or Claude CLI fails to download" and leave the existing binary alone while she works through it.